**Our team has a pile of small bugs nobody wants to touch. If I hand them to Claude Code on the web, do they run on my laptop?**

No. Tasks given to Claude Code on the web, which Anthropic now calls cloud sessions, run on Anthropic-managed cloud infrastructure. You can assign Claude multiple coding tasks there. A bug backlog like yours is one of the uses Anthropic named when it introduced the feature on October 20, 2025. The other two it named were routine fixes and parallel development work.